**What marking a path as literal changes and what it leaves alone**

A trailing `/**` stops being a wildcard and becomes part of the name once an entry is marked literal. Home-directory expansion with `~` and resolution of relative paths carry on exactly as for a plain string. Symbolic links get the handling of a path that holds no glob characters: they are followed, and an allow marked this way does not check for them. All of this describes the `{ "path": ..., "literal": true }` entry in Anthropic Sandbox Runtime (srt).